**Q: We have services in Java, PHP, C# and Go, and a grep for `mcp_servers` missed most of them. What should I search for while renaming an MCP server for Claude Opus 5.6?**

Each SDK spells the MCP connector fields its own way:

| API field | Java and PHP | C# | Go |
|---|---|---|---|
| `mcp_servers` | `mcpServers` | `McpServers` | `MCPServers` |
| `tools` | `tools` | `Tools` | `Tools` |
| `server_name` | `serverName` | `ServerName` | `ServerName` |

C# and Go differ only in the capitalization of the server list. When Claude Opus 5.6 rejects a server name, the first two fields need the new name in every case. The third belongs to `mcp_tool_use` blocks and matters in running conversations, where changing it edits earlier turns and might require dropping the failing blocks.